**Extra room that ends with the incident**

Responders need headroom while an incident is open, and that headroom should disappear when it closes. A Claude Enterprise organization gets this by first noting the member's existing cap, then increasing it, then placing the member in an incident-responders group if wider access is called for. Once the incident system reports closure, both changes are reversed. The incident management system should also decide whether the increase is allowed at all. Together these steps form the Spend Limits API workflow for temporarily raising a member's spend limit during an incident.